**Can I force Claude Desktop on 3P through our proxy, whatever each laptop's OS settings say?**

Yes. Pin the proxy from managed configuration with one of two keys: `egressProxyUrl` for a fixed proxy address, or `egressProxyPacUrl` for a PAC (proxy auto-configuration) script. The pinned setting covers the app, the agent (the Claude Code engine that runs sessions in the Claude and Code tabs) and, on macOS and Windows, the sandboxed shell where the agent's task commands execute.

Check versions before the rollout. Pinning requires Claude Desktop 1.44121.1 or later. Earlier releases ignore both `egressProxyUrl` and `egressProxyPacUrl` and keep following the OS proxy settings, so a device on an older release still uses whatever its operating system names.